A law librarian is asked by the attorneys she supports how much of the U.S. trademark record they could reach through Claude. They want to know whether a tool covers only applications, or also the proceedings and opinions that come from the Board.

The Claude marketplace listing for the GleanMark plugin answers both parts. It says GleanMark gives Claude live access to the U.S. trademark record, which it describes as over 14 million USPTO filings, plus TTAB proceedings and Board opinions. TTAB stands for Trademark Trial and Appeal Board.

In her note to the attorneys, the librarian records three kinds of material: the filings, the TTAB proceedings and the Board's opinions. She also records that the access is described as live, that the coverage is the U.S. record, and that the figure of over 14 million filings comes from GleanMark's listing.